Lena got a greeting back from Claude through AWS Bedrock on her first afternoon, using the `@anthropic-ai/bedrock-sdk` package in a TypeScript tool for a school's timetable office. Now she wants to go beyond that first example, and the introductory material she has read covers little more than installation, credentials and a single request. She is unsure where fuller instructions live.

The place to look is the main Anthropic TypeScript SDK, `@anthropic-ai/sdk`. The Anthropic SDK for AWS Bedrock extends that library, so the main SDK's usage guide, found in the `anthropics/anthropic-sdk-typescript` repository on GitHub, also gives more detail on using the Bedrock SDK. Lena keeps `@anthropic-ai/bedrock-sdk` as her dependency and keeps creating an `AnthropicBedrock` client, because her requests travel through AWS Bedrock, whereas `@anthropic-ai/sdk` is the package for the direct Claude API at api.anthropic.com.